**Q: Public sector org here. Which Claude compliance event shows changes to our SAML identity provider setup?**

Look for `claude_pubsec_identity_configured` in the Claude Compliance API activity feed, `GET /v1/compliance/activities`. It is recorded when the SAML identity provider (IdP) configuration is updated for a public sector organization. Two booleans come with the activity: `idp_saml_config_updated` and `magic_link_toggled`. A third boolean, `magic_link_enabled`, is optional and may be null, so don't write code that assumes it has a value. Take care with the two similar names, because `magic_link_toggled` and `magic_link_enabled` are separate fields, and of the two only `magic_link_enabled` can be absent or null. The record also includes an `actor`.